The Avanquest PDF API Extension, a Claude marketplace plugin that connects Claude Desktop to the Avanquest PDF API, covers a range of PDF tasks. According to its listing, the features include converting PDFs to multiple formats and back, merging and splitting files, compression, page editing, password protection and watermarking. The listing also names advanced analysis of four kinds of PDF content: tags, forms, signatures and attachments.